`tools:` and `serverTools:` configure the two kinds of tools in Claude for Foundation Models (Swift, beta). `tools:` is on Apple's `LanguageModelSession` and takes client-side tools, your types conforming to `Tool`, which the framework runs on the device when Claude calls them. `serverTools:` is on `ClaudeLanguageModel` and enables web search, web fetch and code execution, which run on Anthropic's infrastructure within a single round trip.

```swift
let model = ClaudeLanguageModel(
  name: .sonnet5,
  auth: auth,
  serverTools: [.webSearch(maxUses: 5)]
)
let session = LanguageModelSession(model: model, tools: [FindRestaurantsTool()])
```